Where to run a Claude Code task depends on the task. Well-defined work that can be described up front and reviewed later fits asynchronous execution, which is what a cloud session on remote infrastructure offers. Work that needs frequent course correction or involves uncommitted local changes belongs on the user's own machine, in a local session through an IDE, a terminal or Claude Desktop.